A bookkeeper's app shows Claude two scans at once, a purchase order and an invoice, and asks whether the fine print matches. Its developer can enlarge a rectangle on request, but four coordinates alone do not say which scan Claude means.

The `zoom` tool from the Claude Cookbook's Python recipe, which crops and magnifies a region for Claude, covers this with an optional integer property in its schema, `image_index`:

```python
"image_index": {
    "type": "integer",
    "description": "Which image to zoom into, counting images in the conversation from 0. Omit when there is only one image.",
},
```

Counting starts from 0 and runs over the images in the conversation, so the purchase order sent first is index 0 and the invoice is index 1. The property is not in the schema's `required` list, which holds only the pixel coordinates `x1`, `y1`, `x2` and `y2`. With a single image it is omitted.